**I'm a new grad student and I'd like to try the full problem-selection workflow in the bio-research plugin from Anthropic's knowledge-work-plugins repo. Honestly I'm a bit overwhelmed. What am I supposed to do in the first week?**

The Skill 9 Meta-Framework, the part of the plugin's scientific-problem-selection skill that coordinates the whole workflow, lists four things for week one. First, block time in your calendar; 1-2 hours is enough to start. Second, gather your context, meaning your background, your goals and your constraints. Third, begin Skill 1, called Intuition Pumps, which is the ideation step where you generate candidate project ideas. Fourth, tell Claude your starting point, for example whether you have only a vague area of interest or already have a specific problem in mind.